Months ago, Victor set up one policy to choose where sessions run for a whole group of Slack channels. Now requests in one of those channels fail with an environment message, and a channel shared with an outside partner seems to ignore the policy entirely.

That policy is a Claude Tag channel rule. When a rule sets a channel's environment, the line under **Environment** on the channel's page names the rule. Slack Connect channels and channels with channel-only access don't use it, which explains the partner channel if it is a Slack Connect one. For any other channel, Victor opens the named rule from the **Channels** tab. If the rule's page warns that the environment no longer exists or is limited to some members, he chooses another environment or selects **Inherit**.